**Our revenue dashboard shows a bigger total than Stripe does and I can't work out why. Does Supersql have anything for that kind of problem?**

It does. The Supersql plugin in the Claude marketplace includes a skill called `supersql-check-numbers`, which is about wrong numbers in SQL. Its description lists the symptoms it handles: totals that are too high, rows that are missing, two reports that disagree, and a dashboard that does not match Stripe or the spreadsheet. Your case fits two of those. The skill covers how to find the cause in a few queries, and one cause it names is joins that repeat rows.